**A stand-in customer for a trial run**

Nobody at a landscaping-estimate company wants a real garden center to be the first to find out whether charges land in the right place. Someone suggests trying the new customer-pays flow using only the company's existing Claude organization.

Linked billing, in beta on the Claude API, is meant to be tried first on a test customer: a second Claude organization that the developer owns. With two organizations in hand, the team can see which one actually pays for a request. The second organization has one billing requirement, which is that it pays Anthropic directly. That can be through invoiced billing or through credit that can pay for these requests. A person with the Admin or Billing role in it then approves the company's OAuth app, and needs to be on the app's **Test users** list until the app is live.